**Choosing a streaming pattern in the Anthropic Go SDK**

A Go program that streams from the Claude API can follow one of three patterns. The choice depends on what the program needs from the response.

| Need | Entry point | How the result is obtained |
|---|---|---|
| Show text as it arrives | `client.Messages.NewStreaming` | Type-switch on each event and print text deltas |
| Hold the whole response at the end | `client.Messages.NewStreaming` | `message.Accumulate` on each event |
| Stream while tools are called | `client.Beta.Messages.NewToolRunnerStreaming` (beta) | Range over the runner, then `runner.LastMessage()` |

**Live text only.** With the plain stream, text is reached in two steps. Switch on `event.AsAny().(type)` and match `anthropic.ContentBlockDeltaEvent`, then switch on `eventVariant.Delta.AsAny().(type)`, where `eventVariant` is the matched event, and match `anthropic.TextDelta`. The `Text` field of that delta is what gets printed.

**The complete message.** Do not look for `GetFinalMessage()`, because the Go stream lacks it. Start from `message := anthropic.Message{}`, pass each `stream.Current()` event to `message.Accumulate`, and check the returned error. After the loop finishes and `stream.Err()` has been checked, the full response is in `message.Content`.

**Tools.** The streaming tool runner is a beta helper that takes over two jobs: it constructs every message, and it runs the tool calls in those messages. Printing can also be shorter. On a runner event, `event.Delta.Text` is an empty string unless the event is a text delta, so `fmt.Print(event.Delta.Text)` works with no type switch. When iteration over `runner.AllStreaming(ctx)` is done, `runner.LastMessage()` supplies the last message.

A program that wants the SDK to run its tools picks the runner and accepts its beta status. A program with no tools uses one of the two `NewStreaming` patterns.